The `/tags` command in Claude Code sets spend tags for Claude Enterprise reporting, and sometimes it has to be run again. In the terminal on 2.1.346 or later, a conversation's tags come back when it's resumed on the same computer. Earlier versions, new conversations, and a reloaded VS Code window all need `/tags` again. If the command isn't available, restart Claude Code, or run Developer: Reload Window in VS Code. Both `/tags` and `/project` need feature-flag fetching, so they don't appear when telemetry is turned off.